**An empty diff stops the cloud review**

Being on the base branch with no uncommitted changes leaves nothing to compare, and so does a branch whose every commit is already part of the base. In either state, running `/code-review ultra` in Claude Code yields a refusal that says which branch or commit served as the comparison point and which case applies. The message also offers a remedy: move to the branch with your changes, stage or commit your edits, or supply another base. This pre-review check is part of ultrareview, which is in research preview.